Someone who repeatedly infringes copyright while using Claude can put their account at risk. After copyright owners send Anthropic notices of alleged infringement, the company's response may extend to the account itself: in appropriate circumstances, Anthropic may restrict or terminate the accounts of repeat infringers. Neither outcome is described as automatic, since both depend on the circumstances being appropriate and on the infringement being repeated.